**Q: I came across an event called `agents_md_load` and can't tell what its fields mean, especially `yielded`. Could you walk me through it?**

`agents_md_load` is the telemetry row that Claude Code's built-in agents-md mod sends at the first context of a load, under `claude-md-or-agents-md` and `claude-md-and-agents-md`. It has six properties:

- `mode` is the configured mode.
- `file_count` is the number of `AGENTS.md` files handed to the engine.
- `import_count` is the number of their `@` imports.
- `yielded` says whether `claude-md-or-agents-md` stood down because the project has a `CLAUDE.md` of its own.
- `total_content_length` and `walk_failed` complete the row.

One `$.telemetry.mark` for the feature `agents_md` accompanies it. The mark is either `ok`, or `sad` with the reason `walk_failed`.